**Troubleshooting: members can't sign in to a tunneled MCP server in Claude Enterprise**

*Sign-in from Claude fails, and the identity provider is internal.* If only your network can reach the MCP server's OAuth authorization server, Claude's calls to it must also travel through the MCP tunnel, over a route to that server. An authorization server that is public, publishes public endpoint URLs, and has no source-IP allowlist blocking Anthropic doesn't need this setup.

*The browser can't load the sign-in page.* See whether the authorization endpoint was placed on a tunnel hostname. Those hostnames accept connections from Claude alone. The member's browser needs an authorization endpoint that is public or on a corporate network that the device is on. Tunnel hostnames are for what Claude calls: the metadata, the token endpoint, and any dynamic client registration endpoint, each of which may also be public.

*The route exists, but the proxy doesn't connect to an `https://` authorization server.* Identify the certificate authority (CA). With a public CA, or one that you added to the proxy's image, `upstream.tls.include_system_cas` must be `true`. With another private CA, `upstream.tls.ca_file` must name a bundle that contains it, mounted in the proxy's container. Add to the bundle without removing the CAs that it already holds.

*The server's address isn't allowed.* The default allowed ranges are the RFC 1918 private ranges. For an address outside them, put the narrowest covering range in `upstream.allowed_ips`.

*Other MCP servers stopped working after that edit.* Setting `upstream.allowed_ips` replaces the default rather than extending it. List the ranges that your other servers use as well.

*The route's new hostname isn't covered by the proxy's server certificate.* A wildcard certificate, like the setup component's, already covers it. For any other kind, renew the certificate with one that includes the new hostname.